Anyone who encounters abuse, harassment or other unacceptable behavior may take it to GitHub through its content reporting tools, or may report it to the community leaders responsible for enforcement, the maintainers named in the `CODEOWNERS` file. Community leaders must respect the reporter's privacy and security, and the stated commitment is that "All complaints will be reviewed and investigated promptly and fairly." This reporting process belongs to the Code of Conduct of the GitHub repository anthropics/claude-code-playground.